A manufacturer's admin portal needs a safety badge beside each Claude plugin. The developer assumes the badge will flip to "in progress" whenever a plugin is scanned again, and is puzzled when an earlier verdict keeps showing.

The badge data comes from `content_scan` on the plugin object in the Plugins API, available to Claude Enterprise organizations only. It is the scan result for the served version, the one members receive, and has the fields `status`, `assessment`, and `reason`. `status` is `processing` while the scan runs, `completed` when it is done, or `errored` when no result can be reported. The whole object is `null` when the version was never scanned.

If a version has several scans, the API reports the newest completed one, if any exists, even when a later scan is `processing` or `errored`. The badge needs a separate never-scanned state for `null`.